A warehouse inspection app uploads photos of pallets to Claude Opus 4.6 and asks where the damage is. It draws a box on each photo at the position that the model reports, and the finance team tracks a cost per photo. The developer wants to upgrade to Claude Opus 5.6.

Requests that send images call for two rechecks in this migration: costs and coordinates. For the inspection app, that means measuring the per-photo spend again on `claude-opus-5-6` and confirming that the reported positions still put the boxes in the right places.

The step is listed for Messages API code moving from Claude Opus 4.6, Opus 4.5 or Opus 4.1, and only where images are sent. Running a set of known pallet photos in a development environment lets the team examine both before production traffic switches over.